**Earlier messages missing after continuing a Claude Code cloud session in the terminal**

A Claude Code cloud session brought into the terminal may appear without some of its earlier messages. When this happens Claude Code displays `Loaded from the session's last compaction, so the messages it summarized aren't here.` The missing messages are the ones that had been summarized, and the reason they don't appear is the starting point used for loading: the session's last compaction, the step that summarized them.